**Auto-discovery in Claude Code plugins**

Auto-discovery is how Claude Code finds and loads a plugin's components. Anthropic's plugin-structure skill lists six parts:

1. It reads the manifest, `.claude-plugin/plugin.json`, when the plugin is enabled.
2. It scans `commands/` for `.md` files.
3. It scans `agents/` for `.md` files.
4. It scans `skills/` for subdirectories containing `SKILL.md`.
5. It loads hooks from `hooks/hooks.json` or the manifest.
6. It loads MCP servers from `.mcp.json` or the manifest.

Custom paths set in `plugin.json` supplement the default directories and do not replace them.